Halfway through a setup dialog, Tomasz, an administrator at a publishing house, stops at a box asking him to confirm that his endpoint turns away agents from other companies. He is not sure he can honestly tick it.

The box appears in Claude Tag's **Connect a gateway** dialog and reads "This gateway checks that each token's subject belongs to your organization". He should select it only if the gateway rejects every subject outside his organization, a subject being the token field that identifies one agent. The Claude Tag custom gateway sample (anthropics/claude-tag-wif-gateway-sample) meets this through two config mappings: `principals`, which pins exact subjects, and `organization_principals`, which matches the organization's subject prefix. The optional `channel_principals` mapping should stay commented out, as the example config ships it, because it accepts a matching channel ID from any organization.